A school district's technology coordinator reads about a healthcare privacy option in Claude and goes looking for it out of curiosity. She opens Organization settings > Data and privacy in the district's Claude for Teachers organization, finds nothing of the kind, and suspects that her permissions are broken.

Nothing is broken. HIPAA configuration isn't available for Claude for Teachers school and district organizations, so no HIPAA option appears on that page for them.

These organizations operate under a different framework. Claude for Teachers organizations handle student data under the K-12 Terms of Service and the K-12 Data Processing Agreement, with FERPA-configured protections. Those two documents are what the coordinator should read to learn how the district's student data is handled.